# Worked example: device-code sign-in for a company-wide rollout of Claude Desktop on 3P with Microsoft Foundry

An administrator is rolling out Claude Desktop on 3P (third-party) with Microsoft Foundry to the whole company and wants each person to authenticate as themselves. She picks in-app Entra ID sign-in, in which users sign in with their Entra ID account inside the app. Of its three flows (device code, system browser, OS identity broker), she keeps the default, device code.

She begins in the Microsoft Entra admin center at https://entra.microsoft.com, under **Identity → Applications → App registrations → New registration**, and registers an application. She records the **Directory (tenant) ID** and the **Application (client) ID**, which go into `inferenceFoundryTenantId` and `inferenceFoundryClientId`. The third key, `inferenceFoundryAuthFlow`, selects the flow, and she leaves it unset to get device code.

Next, under **API permissions**, she selects **Add a permission**, finds **Azure Cognitive Services**, and adds the **Delegated** permission **user_impersonation**. It makes the Microsoft Foundry resource accept the issued token, and all three flows need it. The app requests it as this scope:

```
https://cognitiveservices.azure.com/.default
```

She then selects **Grant admin consent**. Her tenant disables user consent, so without this step every sign-in would fail with `AADSTS65001` until consent was granted.

Under **Authentication** she enables **Allow public client flows**, since Entra ID rejects device-code sign-in when that setting is off.

One task remains outside the registration. On the Microsoft Foundry resource itself, she grants the group of employees who will sign in a role that permits inference, choosing **Cognitive Services User**.